**Scope of a Claude Code managed settings file**

A deployed managed settings file, such as `managed-settings.json`, applies to every machine or account it reaches. To give one group different values, the administrator deploys a different file or profile to that group. Organizations on an Enterprise plan have another option: they can give the group its own configuration in server-managed settings, the route that delivers managed settings through the claude.ai console.